**"Already has a different external key attached"**

*I've worked with cloud KMS products for years and expected to just point a Claude workspace at another key. Instead I got "This workspace already has a different external key attached." Which permission am I lacking?*

The message isn't about permissions. With customer-managed encryption keys (CMEK), a Claude workspace's key can't be replaced, so any attempt to attach a different key to a workspace that already has one returns exactly that text. The way to use the other key is to create a new workspace and attach the key there. Remember that a key needs a workspace that retains data, so in an organization on legacy zero data retention (Legacy ZDR), set the new workspace to **Standard data retention** before attaching.